Rain pushed a construction job back by two weeks. The site-management app had uploaded the pour schedule with a ten-day lifetime, and its developer went looking for a way to extend that lifetime on the existing file. With the Files API there is none: an expiry set through `expiresInSeconds` is fixed once the upload happens. In the Anthropic PHP SDK (0.43.0 or later, no beta header), the value is chosen in the `$client->files->upload()` call itself.

The fix is a fresh upload with room for delays, after which the app uses the new file's ID:

```php
use Anthropic\Core\FileParam;

$schedule = $client->files->upload(
    file: FileParam::fromString($content, 'pour-schedule.txt', contentType: 'text/plain'),
    expiresInSeconds: 2592000,
);
```

That gives 30 days from this upload, inside the permitted range of 3,600 to 7,776,000 seconds. Messages that still reference the old file fail once it expires. Expiry is also not a guarantee of deletion.